**`context.scaffold_script` and `--scaffold`**

`context.scaffold_script` is a `case.yaml` field for Claude Code plugin evals (v2.1.269 or later). It names a Bash script, kept in the case directory, that fills the run's workspace with fixture files or a git repository. `claude plugin eval` executes the script only when the `--scaffold` flag is passed. Because the script runs as you, outside the agent's sandbox, use the flag only with suites that you or your organization wrote.

```yaml
schema_version: "1.1"
name: changelog-from-diff
context:
  scaffold_script: fixture.sh
```

```bash
claude plugin eval . --scaffold
```